Version 0.2.194 of the Claude Agent SDK for Python added a logged warning for one specific situation: the SDK has to stop a CLI that is still running. The CLI here is the command-line program that the SDK connects to. The warning shipped in the same release as the `wait_for_background_agents` option, which lets `receive_response()` keep collecting results from background sub-agents after a `ResultMessage`.